An IT administrator at a logistics company gets a ticket from the operations group. They can't find Claude's new shared brainstorming board, although a friend at a smaller firm has been using it without changing any setting. The logistics company is on an Enterprise plan, and the friend's firm is on a Team plan.

The difference in plans explains it. Claude Whiteboards, announced in beta on Anthropic's Claude changelog on November 10, 2026, is on by default on Team plans. On Enterprise plans it is off until an admin turns it on.

To resolve the ticket, the administrator goes to Organization settings > Artifacts and turns the feature on there. Until an admin does so, Claude Whiteboards stays off on the company's Enterprise plan, even though the beta is offered on all paid plans.